**Q: Our team is split, with some repos on GitHub and some on GitLab. We're drowning in PR reviews and untriaged issues. Does Claude Code have anything for both?**

It has an integration for each. The best options for automating pull request reviews and issue triage with Claude Code are GitHub Actions and GitLab CI/CD. Both bring Claude Code into CI (continuous integration), so code review and triage happen as automated work there. For your split setup, use the GitHub Actions integration on the GitHub repositories and the GitLab CI/CD integration on the GitLab ones. If your specific goal is automatic code review on every pull request, Claude Code has a separate option for that, called GitHub Code Review.